**Q: First Anthropic Python SDK versions with Sonnet 4.6 and the Mythos preview model?**

The model `claude-sonnet-4-6` arrived in version 0.80.0 of the Anthropic Python SDK, released on 2026-02-17. Support for `claude-mythos-preview` was added later, in version 0.90.0 on 2026-04-07.

Releases from 0.80.0 through 0.89.0 came after the Sonnet 4.6 addition but before the Mythos preview support, so 0.90.0 is the earliest version that covers both models. Version 0.91.0 has the same release date of 2026-04-07, but the one that added `claude-mythos-preview` was 0.90.0.